The Zoom RTMS handshake, as the Zoom Plugin for Claude documents it, runs across two kinds of WebSocket, with each message identified by a `msg_type` number. On the signaling WebSocket the client sends a handshake request (1) and gets back a handshake response (2) containing the media server URL. The client then connects to the media WebSocket or WebSockets, sends a media handshake request (3) for specific media types and receives a media handshake response (4) confirming the subscription. Last, it sends Ready to Receive (7), after which media data arrives.